**Briefing: further requests Claude can handle with the Bubble MCP**

The Bubble MCP is a beta connection that lets Claude build web and native mobile apps on Bubble. Beyond building screens and logic from a description, Bubble's Claude marketplace listing names five other things a user can ask Claude to do. They fall into three groups.

**Bringing existing work in.** An app started in Claude Code can be imported, after which the user keeps building on it visually in Bubble. Designs can come from outside too: given a Figma file or a screenshot, Claude can be asked to match it.

**Reaching other systems.** Claude can be asked to connect the app to other services. The listing gives Stripe and the user's own API as examples.

**Inspecting and cleaning up.** A user can ask Claude to look up records, and the lookup can target either the app's development database or its live one. When workflows or fields have fallen out of use, Claude can be asked to clear them out.

One architectural point matters for teams shipping to several platforms. On Bubble, the web version of an app and its iOS and Android versions share one backend. As an example, a team might import an internal tool begun in Claude Code, ask Claude to match a screenshot of the layout they want, connect the tool to their own API, and serve web, iOS and Android users from that single backend.